For segmenting video from within Claude, there are two tools named `segment_video_camera_shots` and `segment_video_chapters`; for searching, there are two more named `search_video_moments` and `search_video_summaries`. These four tools are part of Cloudglue, the Claude marketplace plugin from Aviary Inc. that works with video collections through Cloudglue's video understanding platform.